Last night Hannah, a freelance web developer, added a closing line to one of her Claude Code skills telling Claude to lint the new file before reporting completion. This morning she is unsure whether the line actually does anything.

She has built an embedded verification step, a check appended to the skill that produces the work so that it fires automatically. Delba de Oliveira's article on Claude Code verification loops gives a direct test: invoke the skill on a fresh task and confirm that the new step runs as part of the output. For Hannah, that means asking for a brand-new component and watching for the eslint run.

If the step doesn't run, the article's diagnosis is that the skill's description or its earlier instructions aren't pulling the appended check in. Those parts of the SKILL.md file are where she should look next.